A warehouse scheduling tool lets each site choose its Claude model, some newer and some older. The developer wants Claude to reason before proposing a shift plan, and one hard-coded setting does not suit every choice.

The Claude API's `thinking` parameter controls this reasoning, and its shape depends on the model generation. Claude Fable, Mythos 5/5.1/5.2, Opus 4.6 and later, and Sonnet 4.6 and later use `thinking: {type: "adaptive"}`. Older models use `thinking: {type: "enabled", budget_tokens: N}`, where `N` is the token budget for thinking.

In the Python SDK, a request to Claude Opus 5.6 takes the adaptive form:

```python
with client.messages.stream(
    model="claude-opus-5-6",
    max_tokens=64000,
    thinking={"type": "adaptive"},
    messages=[{"role": "user", "content": "Plan Monday's shifts"}]
) as stream:
    plan = stream.get_final_message()
```

The tool picks the `thinking` value from the selected model, sending the `enabled` form with `budget_tokens` only to the older ones.